Members of an organization who work in claude.ai may want Claude to search a knowledge base whose Model Context Protocol (MCP) server is private. Because the server will be used in claude.ai and not in an app you built, the product to pick is Claude Enterprise. The feature that gives Claude the path is MCP tunnels. It is available in Claude Enterprise, and the route to access is a request to your Anthropic account team.